**Q: I run a handful of MCP servers on my laptop. If I only have time for one security measure, which does the most?**

Isolate the server processes. A local Model Context Protocol (MCP) server is an ordinary process running under your account, and process isolation is the mitigation with the most leverage against that exposure. A server that could otherwise read your SSH keys finds only an empty directory. Isolation also does not depend on your vetting being right. Provenance checks, such as identifying the publisher and verifying the package name, can fail, and an isolated server is still contained when they do. The usual starting point is a container for each third-party server.